A freelance web developer has read that Claude Code can write scripts to make several tool calls at once. He opens his terminal, sees no such behavior, and wants to know how to switch it on.

The feature is Code Mode, an experimental opt-in announced on November 12, 2026, in which Claude writes JavaScript that calls tools. It is off by default, which explains why he sees nothing yet. To try it, he sets this environment variable:

```
CLAUDE_CODE_EXPERIMENTAL_CODE_MODE=1
```

He then runs `claude` on Claude Code version 2.1.323 or later. The variable and the version are not the only conditions: the Code Mode docs list other requirements, which he should check. Code Mode may change or be removed in any release.